Makebox is the connector included in Bulk Edit Listings for Etsy, a plugin in the Claude marketplace that edits prices, tags, attributes and shipping profiles on many Etsy listings at once. The Makebox connector connects to mcp.makebox.ai. It comes with the plugin alongside six skills, which handle bulk edits to attributes, prices, tags and shipping profiles, as well as scheduling and undoing those edits.